**TLS-terminating proxy**

A TLS-terminating proxy decrypts HTTPS traffic, inspects or modifies it, and re-encrypts it before forwarding it to the destination. In a Claude Code or Agent SDK deployment, it is what you need in order to modify the agent's HTTPS requests to arbitrary services when you aren't using a custom tool, for example to inject credentials that the agent never sees. Its strength is coverage: any HTTP-based service is handled without writing custom tools. Its cost is added complexity around certificate management.